`extraKnownMarketplaces` (registers a plugin marketplace) and `enabledPlugins` (names the plugins to enable) take effect in Claude Code according to where they are set. From managed settings, an interactive terminal session applies both at session start on every machine that receives the settings, and a `-p` or CI run applies them at session start while installs run in the background. From a repository's `.claude/settings.json`, both kinds of session apply `enabledPlugins`, but `extraKnownMarketplaces` requires a trusted folder.